**Q: I'm an analyst and mostly care about reports and queries, not building campaigns. Does Loomi Connect give Claude anything for that, and what are the tool names?**

It does. Loomi Connect is Bloomreach's plugin in the Claude marketplace, and its tools include `calculate_report`, `estimate_eql_cost` and `execute_analytics_eql`. Alongside those are `get_campaign_calendar`, `get_catalog_usages`, `get_cloud_organization_details` and `call_tool`.

More broadly, the plugin's read access covers Marketing and analytics objects such as projects, customers and events, segmentations, campaigns, scenarios, reports and catalogs. You sign in with Bloomreach SSO (single sign-on), and Claude sees only what your Bloomreach user is already allowed to see.